Changes made to a Claude Managed Agents (beta) session through an update request take effect on the next turn. To see what the request altered, look for an event that lists only the fields whose values changed, not the whole session. At least one field must have changed for it to appear, and its type is `session.updated`.